# How to set up parallel Claude Code sessions with worktrees

Separate pieces of work that run at the same time each need their own checkout of the repository, so that one session's edits can't collide with another's. Claude Code does this with git worktrees.

**1. List the gitignored files every checkout needs.** A new worktree is a fresh checkout, so files such as `.env` are absent. Create `.worktreeinclude` at the repo root, written in `.gitignore` syntax:

```text
.env
.env.local
config/dev-credentials.json
```

Claude Code copies these into each worktree it creates. Stick to small files. An entry for `node_modules` would produce a complete copy for every worktree.

**2. Record the install command.** Dependencies are not installed in a fresh worktree either. Put the project's install command in `CLAUDE.md`, the instruction file Claude reads, so Claude can run it in the new checkout.

**3. Start the session.** From the shell:

```bash
claude -w feature-auth
```

In the desktop app, turning on the **Worktree** option has the same effect. Anthropic-hosted cloud sessions need no such step, since each one receives a checkout of its own.

**4. Exit.** If the session is unnamed, `git status` is clean and no new commits exist, Claude Code can remove a worktree that it created with git. When any of those conditions fails, it asks first. Naming the session with `-n` or `/rename` also causes it to ask before removing anything.